Before adding a new tool for his colleagues, an IT technician at a logistics firm likes to know where each piece will run. An analyst has asked for the Domino Data Lab plugin for Claude, and the technician's question is simple: does any part of it run on the analyst's own machine?

Yes, one part does. Under "What's included", the plugin's page in the Claude marketplace (claude.com/marketplace/plugins/dominodatalab) names a component called Domino Server and labels it "Runs on your computer". For the analyst who adds the plugin, that means Domino Server runs locally on her computer. The technician can therefore record Domino Server as the piece of the Domino Data Lab plugin that carries this label, listed alongside components such as domino-apps and commands such as `/domino-app-init`.